A chat snapshot is what viewers see when they open the link to a shared Claude chat. It includes all messages that were sent before the chat was shared, along with any artifacts. Messages sent after sharing remain private by default, so continuing the conversation does not add to what viewers see. Unsharing the chat and sharing it again updates the snapshot to include the newer messages.